A university department wants Claude quiet in Slack over exam week. Noor, a Claude Tag admin, started copying out its scheduled tasks by hand, fearing a pause would erase them.

She can stop copying. Turning off Claude Tag, the product that runs Claude in Slack, deletes nothing. Claude stops responding where the setting is off, and turning it back on resumes with the existing memory, routines (scheduled and run-once tasks), and sessions.

An Owner or Claude Tag admin can turn off **Enable Claude Tag in this workspace**, **Enable Claude Tag in this channel**, or **Respond in all channels** (or **Respond in channels**) on the **Slack** page. An Owner can also turn off **Enable Claude Tag in Slack** for the organization, or direct messages.

If an Enterprise plan organization has set a retention period for inactive sessions, turning Claude Tag off doesn't stop those deletions.